Sometimes you want logic of your own to execute on every Claude call, either just ahead of the request going out or once the response has come back. The Claude SDKs provide both hooks through SDK middleware. One ready-made example is client-side fallback (beta, Messages API only), which acts after a refusal by resending the request to another model. The Python client accepts it in the `middleware` list:

```python
from anthropic import Anthropic, BetaRefusalFallbackMiddleware

client = Anthropic(
    middleware=[
        BetaRefusalFallbackMiddleware([{"model": "claude-opus-4-8"}]),
    ],
)
```